**Five organization-scoped action groups and their CloudTrail class**

Workspace, external key, telemetry destination, compliance, and rate limit increase request actions are five groups of IAM actions on Claude Platform on AWS that perform organization-scoped control-plane operations. AWS CloudTrail classifies all five groups as Management events, its class for control-plane work, and not as Data events, its class for high-volume, data-plane work. Examples include `CreateWorkspace`, `RegisterKey`, `TestAccountTelemetryDestination`, `ListComplianceActivities` and `CreateAccountRateLimitIncreaseRequest`.